`ZOOM_ZAK` is the environment variable for the host authorization token in the iOS Meeting SDK reference of the partner-built Zoom plugin, which lives in Anthropic's GitHub repository anthropics/knowledge-work-plugins. The reference marks its requirement as "Host start", so the token is needed when a meeting is started as host. It is obtained through the Zoom REST API token flow.